An administrator at a parks agency wants Claude to be able to look up coworkers by name. He ticks one more box on the setup form, saves, and considers the job finished, without telling the colleague who manages Microsoft Entra.

Half of the job remains. The **Access** picker on the **Microsoft 365** card of the Claude for Government Config page controls which Microsoft Graph delegated permissions Claude Desktop requests when a member signs in through the Microsoft 365 connector. A delegated permission lets the application act for a member, limited to what that member can already do. Every permission selected under **Access**, here `People.Read`, must also be added under **API permissions** on the Entra app registration and approved with **Grant admin consent**. The picker cannot be left empty either, because at least one permission must be selected.